**I'd assumed HubSpot's engineering lead sees AI as shrinking his job. Is that what he said?**

No. Francesco Signoretti, Engineering Lead on HubSpot's Developer Experience AI team, said, "Claude Code has helped me become a better engineer." As AI continues to evolve, he expects his role to become more and more creative, with a lot of time unlocked for system design and for understanding the ideal user workflow his team wants to develop. He also described an effect on newcomers: an intern who had recently joined his team shipped updates to production much quicker than he had when he joined HubSpot four years earlier.